**Q: My MCP client throws an error whenever `resultType` is missing, since it's a required field. That's correct behaviour, isn't it?**

Not for older servers. In Model Context Protocol (MCP) version 2026-07-28, `resultType` on the `DiscoverResult` (the `server/discover` payload) tells the client what type of result it has received so that it knows how to parse the object. A server implementing 2026-07-28 MUST send it. Servers on earlier protocol versions do not include the field, though, and a backward-compatibility rule covers them: when such a result arrives with no `resultType`, the client MUST act as if the value were `"complete"`. Change your parser so that it defaults to `"complete"` in that case and carries on.